While building an MCP server of her own, Wen keeps wondering exactly what testers type into the forms it shows inside Claude Code. She has been asking them to paste their answers into chat.

A Claude Code `ElicitationResult` hook hands her that data directly. It runs after a user responds to an elicitation, which is an MCP server's request for input, and a command hook reads JSON on stdin. Besides the common input fields such as `session_id`, `transcript_path`, `cwd` and `hook_event_name`, it receives `mcp_server_name` and `action`, plus the optional `mode`, `elicitation_id` and `content`:

```json
{
  "session_id": "abc123",
  "transcript_path": "/Users/.../.claude/projects/.../00893aaf-19fa-41d2-8238-13269b9b3ca0.jsonl",
  "cwd": "/Users/...",
  "hook_event_name": "ElicitationResult",
  "mcp_server_name": "my-mcp-server",
  "action": "accept",
  "content": { "username": "alice" },
  "mode": "form"
}
```

Because `mode`, `elicitation_id` and `content` are optional, Wen's script should cope with their absence.